**My backend has used the Claude API from application code for a while, but now I want to poke at it straight from a shell prompt. Does Anthropic ship a CLI, and how much of the API does it reach?**

Anthropic's command-line tool for the Claude API is named `ant`, and it reaches every API resource, because each resource is exposed as a subcommand. The Messages API, for instance, is called with `ant messages create`. Beyond sending requests, the tool formats its output for you, filters responses so that you can pull out only the parts you care about, and accepts input from files written in YAML or JSON. All of this happens in your terminal.